# Speed and quality in agent-assisted engineering: the Spotify case

Engineers often describe a trade-off with reliability and quality on one side and speed on the other. Boris Cherny, creator of Claude Code at Anthropic, disputed that framing in an episode of "Office Hours with Boris Cherny" with Niklas Gustavsson, Chief Architect and VP of Engineering at Spotify. To Cherny it felt like a false dichotomy. A team that wants to go faster, he argued, has to automate its quality practices so that they are encoded somewhere Claude can act on them, whether in a skill, a CLAUDE.md file or some other set of instructions, and no longer held in one person's head. He treated this as one case of a general rule about engineering productivity: it always comes from investing in infrastructure. "It's not about working more hours, it's about just making the infrastructure better and better," he said.

Gustavsson added a caution. Spotify was keeping its quality metrics neutral while significantly improving its speed, he reported, "But that does not come for free." The result had required investment in test automation, and he expected Spotify to have to keep investing in its reliability practices, some of which were changing during the transition. An organization that does not invest very actively in quality, he said, runs a real risk of slipping on it.

Spotify's release volume gave the warning weight. By Gustavsson's account the company made something like 4,500 production deployments every day, which leaves many opportunities for things to go wrong. He offered the figure after Cherny suggested that going faster demands still more investment in reliability, and he said Spotify needs good practices to make sure everything reaching production has the quality it wants.